At least twelve months is how long a team relying on server-initiated LLM requests in the Model Context Protocol (MCP) can count on the feature staying in the specification, measured from the release of revision `2026-07-28`. Once that minimum has passed, removal becomes possible. The period comes from the MCP feature lifecycle policy, and the feature concerned is Sampling, which SEP-2577 deprecated in protocol version `2026-07-28`.